Devon's first idea for letting an agent ship a booking site was one shell script, `deploy.sh`, with credentials inside and the environment passed as an argument. Then he realized he had no clean way to permit staging while forbidding production.

Exposing deployment to Claude Code through MCP solves this. Deploy, status and rollback become tools scoped per environment, so what the agent may do is an allowlist instead of a script holding credentials.

One detail decides the design. A rule allowing an MCP tool names the server and the tool, never the tool's arguments. A single server taking the environment as an argument would leave the allowlist unable to tell staging from production. Devon sets up one server per environment, such as `deploy-dev`, `deploy-staging` and `deploy-prod`. Allowing `mcp__deploy-staging__release` then permits staging releases and grants nothing in production.